**Trace export setting in Claude Desktop**

*Claude Desktop, managed config. Key for exporting traces? We use a JSON file, no MDM.*

In JSON, set `tracesEnabled` inside the `otlp` object. This shape works for a local configuration file and for bootstrap remote configuration:

```json
{
  "otlp": {
    "tracesEnabled": true
  }
}
```

The equivalent MDM key, used for plist or registry deployment through device management, is `otlpTracesEnabled`. It is a boolean described as "Export traces". Claude Desktop v1.22209.0, dated 2026-07-16, was the first release to include it, and trace export was marked beta in that release. Check that your machines run v1.22209.0 or later before you rely on the key.